A signed lease can differ from the letter of intent (LOI) or term sheet in two ways: a term may deviate, or the lease may add a right or obligation that the LOI never mentioned. Flagging every instance of both is what the Claude marketplace listing says CREparser Lease Abstraction does when it checks an LOI or term sheet against the signed lease.